Picture a company with a claude.ai organization for chatting and storing content and a Claude Console organization for its Claude API workloads, both in one Claude Enterprise tenant. One key can return the users, roles, groups, and organizations of both, provided it covers the single parent organization that centralizes identity for the tenant. The calls that deliver this tenant-wide view are the Compliance API directory endpoints, which require a Compliance Access Key with the relevant scope.